Automatically fetching part of a schema over the network is forbidden (MUST NOT) for implementations of the Model Context Protocol (MCP) 2026-07-28, even though JSON Schema 2020-12 lets a reference be an absolute URI. What matters is where the reference resolves: `address.json` looks local, yet inside a schema whose `$id` uses `https:` it leads to a network location and falls under the ban. Rejection, not quiet permissiveness, is the recommended (SHOULD) outcome for a schema that cannot be validated because its external reference was left unresolved. The keyword these rules govern is `$ref`.